Looking for "CMEK" or "bucket" among the event types of Claude API organization webhooks, a beta feature, won't turn up the key and storage events, because their names use Admin API vocabulary. A customer-managed encryption key goes by "external key" there, so its failure and recovery arrive as `external_key.failed` and `external_key.recovered`, with the key's `ekey_` ID in `data.id`. A bucket used as customer-owned storage goes by "External Storage", which gives `external_storage.failed` and `external_storage.recovered`, with an `estrg_` ID in the same field.